**Respond automatically: when Claude Tag stops reading**

**Respond automatically** is the default option of a Slack channel's **How Claude participates** setting. Under it, Claude Tag can stop reading the channel's top-level messages and messages in threads it isn't part of, unless the channel is attached to on-call. There are two triggers. One is message volume: Claude counts messages posted since its own last post and can stop once the count is high enough. The other is inactivity: Claude hasn't posted or been @-mentioned in the channel for a while. No notice is posted when Claude stops.